# Troubleshooting: a hook doesn't run, or gets the wrong data, in Claude Desktop on 3P

Hooks run at set points in a session. These entries cover common surprises in Claude Desktop on 3P.

**Symptom: a plugin's hook fires in tasks and chats but never in Code sessions.**
Find out where the plugin came from, because its source decides where its hooks run. The `org-plugins/` directory covers tasks and chats and excludes Code sessions. A plugin from one of the administrator's marketplaces covers all three, and so does a plugin uploaded by the user. Delivering the plugin through your marketplace brings its hooks to Code.

**Symptom: a plugin that the user installed from another marketplace works in only one place.**
The place of installation matters. Its hooks run in tasks and chats if it was installed outside **Code**, and in Code sessions if it was installed for Claude Code. Claude Desktop 20.12914.0 and later add one case: local Code sessions also run the hooks of most plugins installed outside **Code**.

**Symptom: a rule against `git push` is ignored in the Claude tab.**
Look for an `if` condition such as `Bash(git push *)`. The Claude tab doesn't run a hook whose `if` names a shell command. Delete the `if`, keep the `Bash` matcher, and let the script examine `tool_input.command`. The tool name passed to the script is `mcp__workspace__bash`.

**Symptom: a hook meant to read a subagent's findings in a task has no findings.**
This is expected. In tasks, a `PostToolUse` hook on the `Agent` tool gets the subagent's start, not its report.